**First launch and sign-in length on deployed Claude Desktop devices**

A person opening Claude Desktop on 3P for the first time, on a device that received a deployed configuration using AWS sign-in for Claude Platform on AWS, clicks **Sign in with AWS** and authenticates through the organization's IAM Identity Center. How long that sign-in lasts is decided in IAM Identity Center. An admin who wants people to remain signed in for a longer or shorter period changes the setting named **AWS access portal session duration**.